**"Evaluation tier"? Never heard of it. Did our Claude API account get flagged?**

The Evaluation tier is a starting tier on the Claude API. New organizations may begin there, and so may organizations with limited usage history. Its limits sit below the standard limits of the regular usage tiers while your account history is being established. Anthropic uses these lower starting limits as part of how it prevents fraud and abuse, and being new or lightly used is enough to land an organization there. The starting limits increase automatically as your organization builds usage history. Until they do, plan your workload around the lower numbers and not the published standard ones.